Two components, `disk-explorer` and `mac-cleanup`, come together in a single Claude marketplace plugin whose purpose is freeing up disk space on a Mac. They are the only two entries that the plugin's listing shows as included. The plugin that contains them is called Mac Disk Cleaner.